# Briefing: exercising a local clone of the Anthropic SDK for TypeScript

**Subject.** A developer with a clone of anthropics/anthropic-sdk-typescript has two documented ways to put that local copy of `@anthropic-ai/sdk` to work: running an example script inside the repository, or linking the clone into another package.

**Inside the repository: an example script.** The script goes in `examples/<your-example>.ts` and uses the shebang `#!/usr/bin/env node`. Three commands take it from file to a run against the API:

```sh
$ chmod +x examples/<your-example>.ts
$ pnpm build
$ node examples/<your-example>.ts
```

The final command relies on Node.js 22.18 or later, which runs TypeScript files directly.

**Point to watch.** The order of the last two commands matters. An example imports the SDK by its package name, that name resolves to the built output, and so `pnpm build` has to come before the example is run.

**Outside the repository: a link.** Linking connects the clone to a different package, shown here as `my-package`. Starting in the clone, pnpm users run:

```sh
$ pnpm link --global
$ cd ../my-package
$ pnpm link --global @anthropic-ai/sdk
```

Yarn users follow the same two-sided pattern without the flag: `yarn link` in the clone, then `yarn link @anthropic-ai/sdk` in the other package. With either tool, the command in the clone names no package, and the command in the other package names `@anthropic-ai/sdk`.